To turn on the Microsoft 365 server built into Claude Desktop on 3P through JSON or a plist, an administrator adds an entry to `managedMcpServers` and supplies four values. The Directory (tenant) ID goes in `tenantId`. The Application (client) ID of the local-mode app registration goes in `clientId`. A unique label for users to see in connector settings goes in `name`. The fixed value `microsoft365` goes in `server`:

```json
"server": "microsoft365"
```

Leave `url`, `transport`, and `command` out, because Claude Desktop rejects an entry that has any of them alongside `server`.